**Can a Claude Code hook prevent someone from changing models mid-session? And will it see every change?**

**Answer:** Blocking is possible, but the blocking event has a narrower scope than the reporting one. `PreModelSwitch` fires before Claude Code applies a model switch that you or a client requested, and a hook on it can block that switch.

`PostModelSwitch` fires after the session's model has changed. It covers more cases, since it includes changes Claude Code makes by itself, such as restoring the model when you resume a session.

Use `PreModelSwitch` to gate requested switches, and use `PostModelSwitch` when you want to observe model changes, including the ones nobody asked for.